The change count that the Claude Admin API's IP allowlist endpoints (beta) check on each write is ranges added plus ranges removed, and it can't exceed 450. A larger write fails with 400 `ip_allowlist_too_many_changes`. Split the edit across requests: read the list, pick up to 450 changes toward your target, send them, and continue from the response until the list matches. Put additions ahead of the removals that they replace. Each saved list takes effect, so your own address has to be in every one of them.